Marisol, a night-shift nurse, already keeps her household money in PocketSmith, the personal finance software. After a long week she would rather type a question in ordinary words than click through screens to find what she needs.

PocketSmith Complete Access fits that wish. It is a connector, an add-on that links Claude to an outside service, and it is listed in the Claude marketplace. According to the listing, it gives Claude full secure access to a user's PocketSmith data, so the user can work with live finances in plain language.

The listing names the jobs it covers: searching and categorising transactions, tracking budgets, analysing spending trends, forecasting net worth and monitoring cashflow. To start, Marisol opens the listing, selects "Add to Claude" and signs in with PocketSmith when she connects.